**Q: What do the `read_confidence` values mean in the Claude for Manufacturing floor-view setup?**

`read_confidence` rates how well the whole floor plan could be read, based on each label's read mark of `clear` or `unsure`. The `daily-production-report` skill defines three values:

- `clean`: every label is `clear`.
- `partial`: some labels are `unsure`, and they are listed.
- `poor`: more than a quarter of the machines are `unsure`, or the text cannot be read at normal size.

On `poor`, the skill tells Claude to stop and ask for a clearer plan or a larger export, and never to guess labels. The one-quarter threshold is a starting cutoff, not a value that the plant has set.